**Q: On-Call Kit incident log: how many entry types, and when do I use each?**

Three. The `lessons.md` template in Anthropic's On-Call Kit (anthropics/oncall-kit) defines them by what is being recorded:

- **Incident entry.** This is the default. It covers a resolved incident or a "died hypothesis."
- **Investigation entry.** Use it for a long or inconclusive investigation that is worth its trail.
- **GOTCHA one-liner.** This records a tool or environment surprise that is not an incident.

The template's own examples follow this split. Silently skipped tests fixed by reverting a flag are an incident entry, a deploy-status webhook that went dark without a confirmed cause is an investigation entry, and a misbehaving code-search tool is a GOTCHA.